Measuring how a newer Claude model performs on your own tasks is best done through thorough testing long before your current model is due to retire. Once that current model is deprecated, meaning functional but no longer recommended, change the code promptly and move every remaining call before the retirement date, since requests fail afterward. Reviewing Anthropic's deprecation documentation regularly keeps the dates in view. The destination is the model's recommended replacement, or any other active model.